**Decision guide: scoring an eval according to where its answers came from**

Before using an eval to choose between models or prompts on the Claude API, find out who produced its ground truth, the expected answers. Record the finding as a tag with one of three values: human-written, human-verified, or a model's outputs, in which case also note which model.

**The references are human-written or human-verified.** Tag them accordingly and still test their correctness. Take ten cases and derive the expected answers again on your own. Label error is routine even in widely used benchmarks, and each wrong label lowers the highest accuracy that can be measured.

**The references are a model's outputs.** Reference-match scoring, which grades by similarity to the expected output, now rewards imitating that model instead of being right. There are two ways forward:

- Prefer a rubric or a pairwise judge over reference similarity.
- Have a human verify a sample of the references first.

**The references come from the incumbent in a migration.** This is the worst case. The incumbent is the model currently in use, and gold answers derived from it make it look best by construction. A successor model gets penalised for every stylistic difference.

**The question is model A versus model B, and the gold is A's output.** Never use that gold for that comparison. The reference set favours one of the two contestants before any case has been run.